Software development economics, use of coding agents by non-technical teams, and security on both the defensive and offensive sides are three areas where Anthropic looked at what agents may change in 2026. It numbered them Trend 6 (productivity gains reshape the economics of development), Trend 7 (non-technical use cases spread across organizations) and Trend 8 (agentic coding improves defenses but also offensive uses). All three appear under the heading "Impact trends: What agents may change in 2026" in the 2026 Agentic Coding Trends Report.